**Can I just click either usage option to get through Anthropic's account-linking flow and fix it in settings afterward?**

Don't treat it as a placeholder. The question in Anthropic's Verification Portal, which can appear for an AWS account or a Google Cloud project, matters for two reasons. First, certain access levels work only when the answer is **Internal use**. Second, you can't edit the answer on your own later: a change needs Anthropic support.

Pick whichever describes the account accurately. **Internal use** fits assistants, coding help, or data analysis for you or your team, while **Customer use** fits any product or service used by people outside your business. A company with both kinds of use should keep them in separate accounts.